Lena, a data analyst who uses Claude Code daily, wants to know how heavy a plugin is before adding it. So far she has installed each candidate, measured it, and removed it again.

For plugins in the official Claude Code marketplace, that detour is unnecessary, because they show their cost before install. She runs `/plugin`, browses the marketplace's plugin list and selects a plugin. The details pane then shows a **Context cost** section with two lines, `Every turn:` and `When invoked:`.

The preview has a limit. When Lena browses her company's own marketplace, she won't find it, since a plugin in your own marketplace has no **Context cost** section. For such a plugin, `claude plugin details <plugin-name>` in the shell reports the cost once the plugin is loaded, for example after installing it.